Among the events that a Claude Managed Agents session emits on its stream, `session.error` is the one that reports an error. A session is a stateful interaction with an agent, and it exposes both a status and an event stream. The status field describes where the session is in its lifecycle and has four values: `rescheduling`, `running`, `idle` and `terminated`. None of them is an error value. Error reporting belongs to the stream, so client code that needs to know about errors handles `session.error` as it reads events.